**Pre-merge checklist for a Claude tool agent with adaptive thinking (Python SDK)**

Use these checks on an agent modeled on Anthropic's inventory tutorial, which runs `claude-opus-5-6` on the Claude API with a record-lookup tool defined as `get_record`.

**1. One function sends every request.** The system prompt, tools and thinking settings stay the same from call to call, and only `messages` grows.

```python
SYSTEM = (
    "After each tool result, reflect on what it shows and "
    "plan your next step before you act."
)

def send() -> Message:
    response = client.messages.create(
        model="claude-opus-5-6",
        max_tokens=16000,
        thinking={"type": "adaptive", "display": "summarized"},
        system=SYSTEM,
        tools=[get_record],
        messages=messages,
    )
    for block in response.content:
        match block.type:
            case "thinking" if block.thinking:
                print(f"[thinking] {block.thinking}")
            case "tool_use":
                print(f"[tool_use] {block.input['id']}")
            case "text":
                print(f"[text] {block.text}")
    return response
```

**2. Reasoning is printable.** `display` is `"summarized"`, which gives thinking blocks (the blocks that carry Claude's reasoning) some text to show.

**3. All three block types are handled.** A response can mix `thinking`, `text` and `tool_use` blocks, and `match block.type` separates them. The guard `if block.thinking` keeps a thinking block with no text from producing a line of output.

**4. Nothing depends on a thinking block being there.** If a response has one, it is the first block. With adaptive thinking, `claude-opus-5-6` can leave it out when the next step is obvious, so code that always reads `response.content[0]` as thinking is wrong.

**5. `send()` is called from a loop.** A single call ends at Claude's first tool request, with no answer yet. The caller must run each tool call, return the result and send again, until `response.stop_reason` is anything other than `"tool_use"`.